**Timeline: Home Screen widgets in the Claude mobile app, December 2026**

**December 14, 2026.** The Claude changelog published an entry titled "Ask Claude for a Home Screen widget." It announced that people using the Claude app for iPhone, iPad, and Android could now ask Claude for a personal widget, a panel that sits on the device's Home Screen outside the app itself. The feature launched in beta on the Pro, Max, and Ultra plans. Making one took two steps: update the app, then ask Claude in a chat to make a widget for the Home Screen. The illustration for the entry showed a blue meeting widget reading "Budget review in 24:56" with a Join option.

**December 21.** An update to the same entry extended the feature on iPhone and iPad. Users of those devices could now place a Claude-made widget on the Lock Screen as well. They could also run the widget's main action from three places: Control Center, a Lock Screen button, or the Action button. The changelog's example of a main action was logging a glass of water.

The December 21 update also covered widgets that lacked these additions. When a widget on an iPhone or iPad has no Lock Screen version or no control, the user can ask Claude to add one.